# Worked example: creating and linking a Bedrock project for an EFS end customer

A platform serves Claude through Amazon Bedrock and is onboarding Example Co to Enterprise Frontier Safeguards (EFS). Onboarding is repeated for every end customer who uses EFS, once their S3 bucket and KMS key are chosen or set up. Example Co has passed the eligibility check, and Anthropic has approved its user profile, which identifies it to Anthropic. The next two steps are creating a project and linking it to the profile.

The project is for Example Co alone. Neither it nor the profile may ever be reused for another end customer.

```bash
aws bedrock create-project \
  --name example-co \
  --data-retention mode=aws_review \
  --region us-east-1
```

The platform keeps the ID (as `PROJECT_ID`) and the ARN from the response, then requests a new application token for the project:

```bash
aws bedrock start-trusted-access-program-project-application \
  --program-identifier anthropic-efs \
  --project-identifier "$PROJECT_ID" \
  --region us-east-1
```

The returned `applicationToken` is good for about an hour and goes in the `APPLICATION_TOKEN` environment variable.

No SDK method covers the beta linking endpoint, so the Anthropic Python SDK sends a custom request with an Organization Admin's credential. The ARN is copied exactly as AWS returned it.

```python
client = anthropic.Anthropic()

profile_id = "uprof_011CZkZCu8hGbp5mYRQgUmz9"

link = client.post(
    f"/v1/user_profiles/{profile_id}/providers/aws/bedrock_workspaces",
    cast_to=object,
    body={
        "workspace_arn": "arn:aws:bedrock:us-east-1:123456789012:project/proj_abc123def456",
        "application_token": os.environ["APPLICATION_TOKEN"],
    },
    options={
        "headers": {"anthropic-beta": "user-profiles-bedrock-workspaces-2026-10-21"},
    },
)

print(link)
```

An ID starting with `bewo_` in the response marks success. Saving the bucket and key on the project and enrolling the project in EFS follow.